# Worked example: attaching skills to a Claude Managed Agents agent in Python

A finance team wants an agent that builds Excel workbooks and follows the team's own analysis method. Skills, the reusable resources that give an agent domain expertise, cover both needs. Excel is one of the document tasks handled by pre-built Anthropic skills, along with PowerPoint, Word and PDF. The analysis method is specific to the organization, so the team created it as a custom skill through the Skills API and received the ID `skill_abc123`.

With the Python SDK, both go in the `skills` array at agent creation:

```python
agent = client.beta.agents.create(
    name="Financial Agent",
    model="claude-opus-5-6",
    system="You are a financial analysis agent.",
    skills=[
        {"type": "anthropic", "skill_id": "xlsx"},
        {"type": "custom", "skill_id": "skill_abc123", "version": "latest"},
    ]
)
```

The first entry refers to the pre-built skill by its name, `xlsx`. The second uses the ID from the Skills API and includes a `version`, which is optional.

Two APIs took part, and their beta status differs. Creating the agent uses the beta header `managed-agents-2026-04-01`. The Skills API, where custom skill definitions are managed, has left beta and takes no beta header.

This agent attaches two skills, far below the ceiling. A session may have up to 500 skills, and the count is taken once across all agents in that session. A design with several agents in one session should be checked against that single total.